`roles` and `web-origins` are easy to overlook while configuring Keycloak for a self-hosted Claude Managed Agents deployment, because they don't appear until the second page of the list. They have to go along with the other initial scopes of the deployment's client, so that `basic` is the sole survivor. The list in question is on the **Client scopes** tab. One more setting there needs attention: inside the client's dedicated scope, the administrator switches off **Full scope allowed**.